"Case-retry semantics" names a design decision that must be made explicitly in any Claude app eval runner able to re-run a failed test case. A re-run leaves the case with more than one attempt, and each attempt can have its own grade, its own transcript of the exchange and its own usage. The semantics state which attempt's grade, transcript and usage get written to the results. The default for grading is strict per attempt, where passing only on retry is a fail.